**Replay the job on a tiny sample to peek at the plan?**

*Clever idea, maybe: yesterday's Claude Managed Agents (beta) run was expensive, so I'll have the agent redo it on five files and study that dynamic workflow.*

That shows you the wrong workflow. Every new run comes with a new workflow, so the five-file run tells you what the agent wrote today and not what it wrote yesterday. Repeating the work, at any size, never recovers an earlier run's workflow. The way to get yesterday's is to ask the agent in that session to print it, a paid turn, with the words "Do not start another run" included. When that isn't possible, use the old run's `workflow_run.created` event and its threads' first inputs.